**Design note: what an agent can be built from on `bedrock-runtime`**

This note records which Claude features a coding agent can rely on when it runs through Amazon Bedrock's `bedrock-runtime` endpoint, the one that serves the InvokeModel and Converse APIs.

*Building blocks we can use.* The Messages API is supported, as is tool use. The supported tools include the Bash tool, the computer use tool, the memory tool and the text editor tool. Thinking, structured outputs, citations and prompt caching are available too.

*Pieces we must leave out.* Server-side tools aren't offered here, which removes code execution, web search, web fetch and advisor from the design. Agent infrastructure is also missing: Agent Skills, the MCP connector and programmatic tool calling are all unsupported. Claude Managed Agents isn't an option on this endpoint, so the agent is assembled from the Messages API and tool use.

*Long sessions.* Compaction on demand, which summarizes a conversation, is in beta on supported models and is reached through the InvokeModel API. Resumable Messages is likewise a beta feature available through InvokeModel. Because both go through that API, the agent will call InvokeModel.

*Measuring prompt size.* Token counting exists on `bedrock-runtime` for select models only. It goes through Amazon Bedrock's own `CountTokens` API, called with an AWS SDK, so the project needs an AWS SDK dependency for that job. Before committing to a model, we will check that it appears among the models supported for token counting and for compaction on demand.